Tokens that keep working without the self-hosted Agent Proxy are what a Claude Code self-hosted runner and its sessions hold when the runner registers directly. The switch for direct registration stays off unless you pass `--no-agent-proxy-session-tokens` or set the variable below to `1`. It is a setting of self-hosted environments, the Team and Enterprise public beta in which runners execute Claude Code cloud sessions on an organization's own hosts.

```bash
export SELF_HOSTED_RUNNER_NO_AGENT_PROXY_SESSION_TOKENS=1
```